**Add a credential to a Claude Tag bundle (Go)?**

*Anthropic Go SDK. I need to create a credential on an existing bundle. Method and types, please.*

Call `New` on the beta resource `client.Beta.Organization.ClaudeTag.Bundles.Credentials`. Its arguments are the context, the ID of the bundle that the credential is created on, and a params value of type `anthropic.BetaOrganizationClaudeTagBundleCredentialNewParams`.

```go
// params is an anthropic.BetaOrganizationClaudeTagBundleCredentialNewParams
cred, err := client.Beta.Organization.ClaudeTag.Bundles.Credentials.New(ctx, bundleID, params)
if err != nil {
	return err
}
```

On the wire this is POST `/v1/organizations/claude_tag/bundles/{bundle_id}/credentials`. The value in `cred` has the type `*anthropic.BetaClaudeTagBundleCredential`.